**I'm drafting an upgrade runbook for self-hosted Claude Managed Agents with Keycloak as the authorization server. Where do the realm tests fit, and can agents keep running through them?**

Put them after any upgrade, at a time when no agent works. Three of the deliberate changes can stop any agent, not just the test agent:

- changing the MCP server's URL in every scope's mapper
- changing the **Custom audience mapping** value on the deployment's client
- replacing the `jwt-claim-enforcer` executor's claim name

Removing a role from the test agent's user is the one exception. Add two more lines to the runbook: if a test fails, fix that check and repeat every test, and delete the test agent's user afterward.